**Raising a Claude Tag Bundle's repository from read-only to write access**

Giving a Bundle write access to a repository that it currently holds as read-only takes two lists in one request. With the Claude Tag API (beta, limited to Claude Enterprise organizations), send the write list `repositories` (`Repositories` in C# and Go) together with `read_only_repositories`. If only the write list arrives and a newly added entry covers a read-only repository, the API answers with status `400` and names the affected entries in `error.details.repositories`. Removing those entries leaves the read-only access as it was. The error code for this refusal is `repository_read_only`.